A manifest with a nonstandard name, stored outside any `.claude-plugin` directory, can be checked either as a marketplace or as a plugin, and its contents settle which. An array under `plugins` signals a marketplace. So does the pairing of `plugins` with `owner`, or a marketplace-only field like `owner` when no plugin-only field like `author` accompanies it. Everything else is treated as a plugin manifest. Claude Code applies this field-based detection in `claude plugin validate` whenever the file is called neither `plugin.json` nor `marketplace.json` and isn't in `.claude-plugin`.